Halfway through a Claude Help Center article, a bookkeeper realizes that the steps don't match his situation and he needs to ask a question. His habit has been to switch back to the app and dig through menus to find help. He can skip that, because the support messenger is available from the page he is reading.

Anyone who is logged in to a Claude or Console account can click the icon in the lower right corner of any Help Center page. That opens the support messenger, where he can start chatting with Fin, Anthropic's AI support bot. This route works for any account type. The condition is being logged in to the Claude or Console account, so he should sign in first if he hasn't already.